**Q: Since Claude Opus 5.6 can read Fable 5.2's thinking, it must handle older Fable versions as well, right?**

It doesn't. Claude Opus 5.6 reads thinking blocks from Claude Fable 5.2 and Claude Mythos 5.2, but it can't read blocks from Fable 5.1, Mythos 5.1, Fable 5, or Mythos 5.

Besides the two 5.2 models, Opus 5.6 reads blocks from itself, Opus 5.5, Opus 5, Sonnet 5.6, Sonnet 5.5, and Haiku 5.5, plus the earlier group every Claude model reads (Opus 4.8, Sonnet 5, Haiku 4.5, and earlier Opus, Sonnet, and Haiku models).

A Fable 5.1 conversation can still move to Opus 5.6. Keep the thinking in your history: the API leaves those blocks out of that request, unbilled, and Fable 5.1 reads them again when you switch back.